An open-source blueprint exists for building shopping and merchant agents with Claude, and it is not tied to one build path. It runs on all three: Claude Managed Agents, the Claude Agent SDK, and the Messages API. The production guide that shows how to build from this blueprint is the commerce agent guide on Claude Platform, located at https://platform.claude.com/docs/en/about-claude/use-case-guides/commerce-agents.